A code-audit service shows results as soon as the first batch job ends. Customers complain that the report changes minutes later, because the agent kicked off a second pass over the suspicious files.

The service is built on Claude Managed Agents (beta), where the session's agent writes workflows, programs that run many agents and combine their results. Each execution is a workflow run. The agent can start a new run when it reads the result of an earlier one, so a single `workflow_run.status_ended` doesn't settle the matter, and the client has to check again.

To handle this, the service keeps reading the event stream after a run ends and records any new `workflow_run.created`. It declares the audit finished only when every run it saw created has ended and a `session.status_idle` with `stop_reason` `end_turn`, not caused by its own request, arrives afterward.